# Memory Tools in Claude Managed Agents on Amazon Bedrock

The beta Managed Agents API on Amazon Bedrock names each memory tool with an identifier of the type `BetaManagedAgentsMemoryToolName`. That type is a fixed set of seven strings: `memory_list`, `memory_read`, `memory_search`, `memory_write`, `memory_str_replace`, `memory_append` and `memory_delete`.

These seven tools fall into two groups according to what they do. Three of them read: `memory_list`, `memory_read` and `memory_search`. The remaining four write: `memory_write`, `memory_str_replace`, `memory_append` and `memory_delete`. Note that `memory_delete` belongs to the writing group, as does `memory_str_replace`.

## The resolved configuration of one tool

The object `BetaManagedAgentsMemoryToolConfig` describes how one specific memory tool is configured, with every default filled in. It has four fields:

- `name` is the memory tool identifier, one of the seven strings above.
- `type` carries the same value as `name`.
- `enabled` is a boolean.
- `permission_policy` is the permission policy for tool execution.

Because `type` repeats `name`, a configuration whose `name` is `memory_search` also has `memory_search` as its `type`. Either field therefore tells a reader which tool the object describes, and from that identifier whether the tool is one of the three that read or one of the four that write. A configuration for `memory_append`, for example, concerns a writing tool, while one for `memory_list` concerns a reading tool.